Nadia tracks spending for a startup's engineering team. Since Claude Code began routing through an LLM gateway, long conversations show high `input_tokens` on every turn with almost no cache activity in `usage`. Nobody has seen an error. The gateway's author mentions that he flattens message content into plain strings.

That flattening breaks prompt caching. The feature has no beta header pairing in Claude Code. It relies on `cache_control` markers that Claude Code attaches to `system` blocks and to `messages` entries, including `role: "system"` entries appended mid-conversation. When a gateway breaks this, no error appears and the conversation bills as uncached input on every turn, which matches the pattern Nadia found.

The gateway must forward `cache_control` unchanged wherever it appears, and it must not convert block-form `system` or message content to plain strings.